While testing a review tool for a group of surf schools, a developer grabs the wrong key from his shell history. To his surprise, it opens a message that Anthropic had flagged, and the message belongs to a different school's Claude organization.

This can be expected behavior on Claude Platform. The usual route in the beta Safety Cases API is to get an access token to read a Safety Case's flagged message, but other keys can have that ability too. In some organizations, keys with `read:org_audit` can read flagged messages, and so can keys with `read:compliance_user_data`. Some of these keys reach the flagged messages of every organization under their parent organization.

This doesn't hold in every organization or for every such key. It also differs from access to the Safety Cases themselves, where a `read:org_audit` key is confined to its own organization and works only if that organization has a parent.